**Is polling `healthy` enough to monitor our EFS bucket?**

*Our monitor reads `healthy` from the Admin API and pages us on `false`. I consider that done. Am I missing something?*

You are. On an Amazon S3 bucket used as customer-owned storage with Enterprise Frontier Safeguards (beta), `healthy` reflects the latest check that set it. When a day's check ends with no result, `healthy` and `last_checked_at` (the time of that check) don't change. A bucket can therefore stop working while `healthy` still reads `true`, and your monitor would stay quiet.

Add a signal from the bucket itself. While you're sending requests, confirm that new objects keep appearing under `slab/` or `safeguards-data/slab/`. Watching those prefixes is how you notice a failure that the two fields miss.